An analytics platform may apply its own advisory-fee assumption. When a read carrying such an assumption goes into a client review prep document, a fee-basis line says what the assumption is and how it differs from the performance shown; otherwise the line is left out. Nearby lines identify every system read, with its stated as-of date and any returned link, and what the analytics ran on: a saved portfolio by name and date, or "built from today's holdings" (dropped if no analytics ran). All three lines belong to the Data Note in the `/pre-meeting` template of Anthropic's Claude for Financial Advisors plugin.